Keeping the organization UUID out of the Terraform files still leaves the question of how the provider receives it. On the Claude API the beta Anthropic Terraform provider requires the ID and reads it only from its provider block. The route is a string variable declared as `variable "organization_id" { type = string }`, a line `organization_id = var.organization_id` inside `provider "anthropic"`, and an exported environment variable that fills it, `TF_VAR_organization_id`:

```sh
export TF_VAR_organization_id="<organization UUID>"
```